**What comes back in the body when I create a Claude Enterprise invite? Also, where do I pass the expiry date?**

You don't pass one. The server assigns `expires_at`, and you read it from the response. The Admin API returns an invite object with `type: "invite"`, an `id` that starts with `invite_`, and the fields `email`, `role`, `invited_at`, `expires_at`, `accepted_at`, `status` and `rbac_group_ids`. On a brand-new invite, `status` is `"pending"` and `accepted_at` is `null`:

```json
{
  "type": "invite",
  "id": "invite_01QrStUvWxYzAbCdEfGhIj",
  "email": "newhire@example.com",
  "role": "managed",
  "invited_at": "2026-07-06T16:20:11Z",
  "expires_at": "2026-07-27T16:20:11Z",
  "accepted_at": null,
  "status": "pending",
  "rbac_group_ids": ["rbac_group_01UvWxYzAbCdEfGhIjKlMn"]
}
```